Keeping one report section's synthesis current as new research answers arrive is a job that the Clinical Trial Forecast skill gives to an agent through a templated prompt. The template has slots for the kind of report (`{{report_kind}}`), the indication (`{{indication}}`), the goal (`{{goal}}`), the section title (`{{section_title}}`) and the question that section addresses (`{{section_question}}`). An agent working from it covers one section only. This template is the integrator prompt, stored as `clinical-trial-forecast/prompts/integrator.md` in the anthropics/life-sciences repository on GitHub.